**Troubleshooting the Anthropic Terraform provider after outside changes**

**Symptom: the plan warns that an object is gone and offers to create it.**
Someone deleted or archived the object outside Terraform. Proposing to create it again is the provider's normal response.

**Symptom: the plan returns an error for a removed service account.**
Service accounts, workspace service accounts, and federation resources are a special case. When one of these was deleted or archived outside Terraform and your credential is a federation profile or a login lacking the `org:admin` OAuth scope, you get an error where the warning would be.

**Symptom: an `anthropic_beta_deployment` (beta) shows `status` as `paused`.**
A run failed in a way that retries can't repair, for example because its environment or vault was archived or deleted, and the API paused the deployment. Read `paused_reason` for the cause. `status` is read-only, and Terraform won't resume the deployment for you. Repair the cause first, then unpause it.

**Symptom: "Skill changed outside Terraform".**
A version of your `anthropic_skill` was published by some route other than Terraform. The plan is unable to display the differences in the files. It proposes publishing the files you declared as a new version, and the next apply carries that out.

**Symptom: `terraform destroy` succeeded, yet a memory store still exists.**
Once someone archives a memory store (`anthropic_beta_memory_store`), Terraform no longer manages it. Destroy finishes without error and leaves behind the store and whatever documents it still holds. List stores with `include_archived` to get the store's ID, then delete the store through the API.